For a co-browsing session to reconnect after the page is refreshed, the browser must have third-party cookies enabled. A second caution concerns privacy mode, which may limit certain features. Both points apply to the Zoom Cobrowse SDK and appear among the platform requirements in zoom-cobrowse-sdk, a reference skill of the partner-built Zoom plugin in the anthropics/knowledge-work-plugins GitHub repository.